Ingrid administers Claude for a publisher on an Enterprise plan that uses custom roles. The research staff should be able to have Claude browse and click through websites, but the interns aren't ready for it. She has been keeping a spreadsheet of who was told yes.

Access to Claude in Chrome, the extension that lets Claude read, click, and navigate websites, is controlled by two settings. The organization-level toggle, **Enable for your team** in Organization settings > Claude in Chrome, enables or disables the extension for the entire organization. The per-role capability is one that admins can grant or withhold, and it applies to Enterprise organizations using custom roles.

Ingrid can leave the toggle on, grant the capability to the researchers' role, and withhold it from the interns' role. This permission is separate from Claude Cowork access and isn't inherited from it.